`user.define_outcome` and `user.message` are alternative ways to kick off a Claude Managed Agents session. Send one of them or the other, never both. The first defines a deliverable with a rubric that the harness grades each iteration against, and the second sends the agent an ordinary message. Python code submits either event through the beta method `client.beta.sessions.events.send`.